**Q: Endpoint for Zoom meetings and minutes per day? And what comes back?**

Call `GET https://api.zoom.us/v2/report/daily` with the `year` and `month` query parameters. This is Zoom's daily usage report. The usage-reporting guide in the partner-built Zoom plugin (Anthropic's `knowledge-work-plugins` repository) requests January 2024 like this:

```bash
curl -X GET "https://api.zoom.us/v2/report/daily?year=2024&month=1" \
  -H "Authorization: Bearer {accessToken}"
```

According to that guide, the response holds `dates[]`, `total_meeting_minutes`, `total_meetings` and `total_participants`. The guide's examples treat `dates` as an array with per-day entries. The guide also states that the reporting APIs need an admin or owner account and the `report:read` scope.